Lucía wants her chat bot, which runs Claude Code jobs for a support team, to post a status such as "attempt 2, next try shortly" instead of a vague "please wait". She has been counting failures herself and hard-coding a maximum.

The `system/api_retry` event, which `claude -p` emits in `stream-json` output before retrying a failed API request, already carries those numbers:

* `attempt` is the current attempt number, starting at 1.
* `max_retries` is the total retries permitted for this failure's cause.
* `retry_delay_ms` is the milliseconds until the next attempt.
* `error_status` is the HTTP status code of the failed attempt, or `null` when the attempt got no HTTP response from the API.
* `uuid` uniquely identifies the event, and `session_id` names the session it belongs to.

Her bot should read `max_retries` from each event and handle a `null` in `error_status`.